The `null` rows of `tags.claude_apps` are not limited to untagged chats. In Claude Platform's Usage and Cost Analytics API (beta header `analytics-usage-cost-2026-08-24`), this field reports chat and session tags, and tagged chats or sessions can contribute to `null` in three ways. The app may not have sent the tag with some usage. Part of each claude.ai Research run's cost has no value. Usage in a project that had no value for the tag also has none, even if the chat or session had one before moving there.